**Q: I saw a "Verified" label on the Adspirer Social Ads plugin. That refers to the developer's identity, right?**

Right. In the Claude marketplace, Adspirer Social Ads carries the Verified developer tier, and Verified plugins come from developers whose identity Anthropic has verified. The developer in this case is Adspirer, which makes the plugin for running Meta Ads and TikTok Ads from Claude. Browsing by category will turn it up in three places, since the Adspirer Social Ads listing files it under Marketing, APIs and Finances.